**I'm new to this and want Claude to work with MSCI index numbers. Which of the MSCI Connector's tools should I be looking at?**

Six of the tools in the MSCI Connector for Claude are named for index data. Three begin with `search`: `search_index_indexes`, `search_index_datapoints` and `search_index_securities`. Two begin with `fetch`: `fetch_index_data` and `fetch_index_timeseries`. The sixth is `get_index_dashboard`. Besides these, the connector has three more tools with `index` in their names, all concerning methodology, such as `search_index_methodology`. Index is one of the areas that MSCI's Claude marketplace listing says the connector covers, and MSCI describes access to that proprietary data as entitlement-based.